Which addresses should a furniture retailer's customer-service agent be able to reach? It reads a ticket, checks the order, consults the help center, and drafts a reply. The developer's first list names both the help center and the order system.

The order system can come off. The retailer's own application runs the order lookup, so that step needs no host in the environment. Only the help center has to be listed, for the `web_fetch` tool. In Claude Managed Agents (beta), a cloud environment with `limited` networking and a single entry in `allowed_hosts` expresses this. With the Python SDK:

```python
environment = client.beta.environments.create(
    name="support-agent",
    config={
        "type": "cloud",
        "networking": {
            "type": "limited",
            "allowed_hosts": ["help.example.com"],
        },
    },
)
```

Including `networking` explicitly matters, because a create request that omits it might get `unrestricted`.